**A colleague told me the Tropic plugin for Claude compares our software prices against something like $18 billion of real deals. Is that right?**

Yes, that matches what Tropic claims. Its listing in the Claude marketplace says that connecting Tropic to Claude lets you benchmark your software and AI pricing against "$18B+ in verified technology transactions", meaning more than $18 billion. Benchmarking here means comparing the price you pay with the prices in those transactions to see whether you are overpaying. The figure and the word "verified" are Tropic's own description as given in the listing. One of the plugin's tools, `run_price_benchmark`, is named for this kind of comparison.